A failed step leaves the decision with the user and keeps the work recoverable. Claude is instructed to offer two choices, retrying the step or exiting, and to save the current state for resume capability. This handling applies to Steps 0 and 1, the intervention intake and the research into trials and FDA guidance, which make up the Research Only workflow of the clinical-trial-protocol-skill that Anthropic publishes in its anthropics/life-sciences repository.